While writing a provisioning script for new servers, an engineer at a car-wash chain tests the shift-planning agent on a clean machine under a service account named `worker`. The job fails, and two lines appear in the log: `cannot create the memory store's folder` and `the worker host must make this mount path writable`.

The agent's sessions attach a memory store. In a Claude Managed Agents (beta) self-hosted environment, the SDK's `EnvironmentWorker` (Python, TypeScript or Go) downloads each store to `/mnt/memory/<store-name>/`, so the user running the worker needs permission to create directories under `/mnt/memory`. This account lacks it.

The fix belongs in the provisioning script, with the real account name in place of the placeholder:

```
mkdir -p /mnt/memory && chown <worker-user> /mnt/memory
```

A session left `idle` by the failure is re-queued by sending `user.interrupt` afterwards.